When a Zoom Meeting SDK integration reports "join failed", the trouble usually comes down to one of two things: how the signature was generated, or inputs that do not match. That diagnosis comes from a partner-built Claude plugin in anthropics/knowledge-work-plugins on GitHub, the Zoom plugin, which helps developers plan, build and debug Zoom integrations. Its meeting-sdk skill states the point in a document titled "Meeting SDK Signature Playbook".